**Q: Getting `MCP server sentry already exists in local config`. I thought re-running the add command was harmless?**

Re-running it fails. In Claude Code, `claude mcp add` rejects a server name that already exists at the same scope, and this error says a Model Context Protocol (MCP) server called `sentry` is already in your local config. You would see it after running this command a second time, for example if you already added `sentry` while following the MCP quickstart:

```bash
claude mcp add --transport http sentry https://mcp.sentry.dev/mcp
```

Since the server is already there, skip the add step. If your goal was to sign in, run `/mcp` at the Claude Code prompt and follow the login steps in your browser.